Learning what one did not know is cheap early and expensive to fix later, which is the case Thariq Shihipar makes for five activities: explainers, brainstorms, interviews, prototypes and references. His practical suggestion is to open a project by asking Claude for help identifying unknowns, his word for mismatches between one's prompts and the real codebase or constraints. Shihipar, of Anthropic, makes both points in the conclusion of his July 6, 2026 field guide to Claude Fable 5.